**Storing the science tasks that all tiers share**

Investigation tasks and Claim, Evidence, Reasoning (CER) tasks have identical text on the Below, At and Above worksheets of a differentiated science lesson. Anthropic's `k12-lesson-differentiation` skill (anthropics/k12-teacher-skills on GitHub) stores them one per key in `differentiation.json`, with a `student` facet for the task and a `teacher` facet, a plain sentence that gives the difficulty and what to watch for. A worksheet pulls task N with this block instead of re-typing it:

```json
{"type": "from_shared", "key": "tN", "label": "N"}
```

The numbered keys run from `shared.t1` to `tN`.